**Revocation (Red Team Access and Specialized Access)**

Revocation is a security requirement of Anthropic's Cyber Verification Program (CVP) for customers that hold Red Team Access or Specialized Access. It obliges the customer to be able to revoke any compromised credential or identity within 24 hours. The time limit is the same at both access levels, and it covers identities as well as credentials.